Records of Anthropic personnel viewing your data may exist for one workspace and be absent for the next, because activation happens workspace by workspace. Only organization-wide enablement gives records to the other workspaces. With Enterprise Frontier Safeguards, or with Enterprise Data Controls, a Claude Platform beta, activation needs no separate step and there is no way to disable it. The feature that behaves this way is Access Transparency.